**Q: How do I stop developers from exempting their own commands from the Claude Code sandbox?**

Use the managed setting `sandbox.allowManagedExcludedCommandsOnly`. It was added in Claude Code 2.1.345, released on December 10, 2026. With it, only admins can exclude commands from the sandbox, so a developer can't take a command out of the sandbox on their own. Excluding commands remains possible, but the decision rests with admins. Because `sandbox.allowManagedExcludedCommandsOnly` is a managed setting, put it in your organization's managed settings. Since it arrived in 2.1.345, check developers' machines with `claude --version`.